An open-source maintainer keeps a text file of long prompts on her desktop. Several times a day she finds the one that sets up an isolated project copy, copies it, and pastes it into Claude Code.

A custom slash command in Claude Code replaces that routine. It is a saved prompt that she invokes by name. To create one, she adds a `.md` file to `.claude/commands` and puts the prompt text in it:

```
.claude/commands/create_worktree.md
```

Her prompt asks Claude to create a Git worktree, which is a complete copy of the project in a separate directory. She now runs it by typing `/project:create_worktree feature_a`. The prompt can reference `$ARGUMENTS`, which gets replaced with whatever she passes to the command, in this case `feature_a`. A second file, `merge_worktree.md`, holds her merge prompt.